**Q: Fresh cluster on Ankra from Claude: which command, and how much of the setup does it cover?**

A: Use this slash command from the Ankra plugin in the Claude marketplace:

```
/ankra-new-cluster
```

It stands up a new Ankra cluster. The command's description names seven areas: provider, region, instance family, GitOps, ingress, DNS and TLS. Its coverage therefore runs from where the cluster lives and which instance family it uses through to GitOps and the networking pieces, namely ingress, DNS and TLS.